An agent deployment for a font foundry's website needs a token for the foundry's GitHub repository. The engineer has seen the agent's system prompt sitting in Terraform state as readable text, so he expects the token to land beside it and has started on a script to strip it out after each apply.

He can drop the script. In the Anthropic Terraform provider, which is in beta, a deployment's GitHub repository token is a write-only argument, like the secrets of vault credentials. Terraform sends these values to the API and doesn't store them in state or plans. They are the exceptions among Managed Agents resources: system prompts, custom tool schemas, memory content and skill files written as `content` do end up in state.

Variables that supply write-only arguments should be declared with `ephemeral = true`. To send a new token later, he changes the companion `_wo_version` argument.